A platform engineer named Wen has written a custom classifier called `change_risk` for Claude Approvals. She wants evidence that it answers correctly before she merges it, and so far she has only eyeballed a few results.

Claude Code's `/eval-builder` command covers this. Besides testing `/code-review`, it can test a custom classifier for Claude Approvals. At the Claude Code prompt in her terminal, Wen adds `classifier` and the classifier's name:

```text
/eval-builder classifier change_risk
```

Claude helps her pick past pull requests, and she says which answer the classifier should give for each. The eval then runs the classifier on them and shows how many answers were right.

The classifier's `outputs` key has to use `criteria` or `ordinal` types. `/eval-builder` is in public beta and needs Claude Code v2.1.346 or later and a Claude subscription rather than an API key.